Retrieve a Vault, a beta endpoint of the Claude API, can be called with curl against `api.anthropic.com`. The command fetches one Claude Managed Agents vault, a store of credentials for agents, whose ID is in `$VAULT_ID`. It sends a version header, a beta header and the API key as a bearer token:

```bash
curl https://api.anthropic.com/v1/vaults/$VAULT_ID \
    -H 'anthropic-version: 2026-10-21' \
    -H 'anthropic-beta: managed-agents-2026-04-01' \
    -H "Authorization: Bearer $ANTHROPIC_API_KEY"
```